A migration plan for requests that have been skipping Claude's reasoning step needs a replacement setting when the target model always thinks. The recommended place to begin is `low` effort, since no value of the Messages API field `thinking.type` will turn thinking off there. This applies to moving a thinking-off workload to Claude Sonnet 5.6.